The Zoom Plugin's Phone troubleshooting guide records an Android caveat under its entry on Zoom Phone URI launch inconsistencies. According to the guide, the docs explicitly note that Android has no support for `zoomphonecall` or `tel` because of system limitations. Both `zoomphonecall://` and `tel:` appear in the guide's list of valid schemes, and the guide also tells developers to check that platform caveats are handled. The Zoom Plugin is a partner-built Claude plugin.